**Why a resumed stream can show the same text twice**

Duplicate output in a chat display can come from a stream delta marked `replayed: true`. The client skips such a delta on screen if it already showed that output, but it still builds the content block from every delta. This marker belongs to the stream events of Resumable Messages, the Claude API beta (`resumption-2026-10-08`) for continuing unfinished turns. Beyond stream events, the feature also specifies the response fields and the stop reasons that a client reads when it is enabled.